Each night an online bookshop generates descriptions and category tags for thousands of newly listed titles. A script sends them to the Claude API one after another at standard prices, although nobody reads the output until a day or two later.

This job suits the Batch API, which processes requests at 50% off. There is no quality cost. The tradeoff is time: results arrive within 24 hours, so the discount fits only work that can wait that long.

The developer separates traffic by urgency. Catalog descriptions and tagging move to batch processing, since a result arriving up to a day later still meets the shop's schedule. The live chat where a shopper waits for a recommendation stays on ordinary requests. Anthropic counts batch processing among the free wins, meaning levers that cut spend without touching quality, alongside prompt caching and token hygiene.